**Q: I did well on law school issue-spotters, and I figure bar practice questions should be harder than those. Does the law-student plugin's MBE mode turn up the difficulty?**

The bar-prep-questions skill in Anthropic's claude-for-legal repository ranks them the other way. It tells Claude to pitch questions in MBE mode, its multiple-choice mode, at bar-level difficulty and not at law school issue-spotter difficulty, which the skill says is higher.

Its stated reason is that "Bar questions are about knowing the black-letter rule and applying it cleanly." The questions are therefore meant to test whether you know the rule and can apply it to the facts given.